An IT trainer is writing an onboarding guide and has drafted nine separate pages, one per tool, on what staff should expect when Claude changes models mid-conversation after a message is flagged. She assumes each app behaves differently.

A single page is enough. The feature is automatic model switching: when a request to Claude Opus 5.6, Opus 5.5, or Opus 5 falls back, Claude re-runs it on a less capable model in the same conversation. It works the same way in all of these:

- Claude on the web
- Claude Mobile
- Claude Desktop
- Claude Cowork
- Claude Code
- Claude Design
- Claude for Microsoft 365
- Claude Tag
- Claude Science

Her guide needs one caveat for the company's developers. The Claude API handles model switching differently: it isn't active by default, and API customers must opt into fallbacks and configure them.